A developer at a video studio has copied a progress bar into her chat tool for batch rendering. The bar side is done, and she now asks what her server should call to say how much work is finished. For the progress widget in the `build-mcp-app` skill, part of the `mcp-server-dev` plugin in anthropics/claude-plugins-official, the MCP server emits progress with `extra.sendNotification` and the method `notifications/progress`:

```typescript
extra.sendNotification({ method: "notifications/progress", ... })
```

The skill's widget-templates reference elides the remaining fields and refers readers to its companion file `apps-sdk-messages.md`. Emitting from the server matters because the widget's `app.ontoolresult` handler fires when the job completes, and intermediate updates reach that handler only if the server streams them.